If every turn starts failing for agents with the default toolset after web tools are enabled on a self-hosted Claude Managed Agents server, one known cause is a model gateway rejecting the tool definitions. The way to avoid this is to get confirmation from whoever owns the gateway, before turning the tools on, that it forwards the `web_search` and `web_fetch` definitions without modification to a provider able to run them.